**Why a file path doesn't reveal who wrote a line in the Anthropic Python SDK**

Working out whether a line of the Anthropic Python SDK came from a person or from the code generator takes more than a look at the path. No comment marks a file as generated, and many generated files also hold hand-written imports, methods and entire blocks. The CLAUDE.md of anthropic-sdk-python says that everything beyond `src/anthropic/lib/`, `examples/` and `tests/lib/` comes from the generator with custom code mixed in, and it names the core modules `_client.py` and `_base_client.py` as examples.